**A few minutes after our Inference hooks breaker tripped, our server logged prompts about once a minute that no user sent. What are those?**

Most likely they are recovery tests. After sustained server failures trip the circuit breaker in Inference hooks (Claude Enterprise), Anthropic waits 3 minutes and then sends your AI security server a background test request, at most about once per minute. No user request is involved. Any valid verdict, allow or deny, resets the breaker and resumes enforcement. Otherwise the breaker stays tripped and the tests continue.

The test request is a prompt, so a server that handles only files (file checks are in beta) must answer it too. These tests run only while your Inference hooks settings are unchanged since the trip.